**When to consider prompting training for Claude Code users**

Extra training on effective prompting techniques is worth considering when a team accepts fewer of Claude Code's suggestions than its organization anticipated. The number that reveals this is the suggestion accept rate, or code acceptance rate, an organization-level metric in Claude Code usage analytics. A Team plan Owner or Primary Owner finds it under Analytics > Claude Code on the Usage tab. Enterprise Owners, Primary Owners and Admins with the required seat, and Console users with an Admin, Billing or Developer role, also have access to the analytics.